**If I have Claude draft a reply in Outlook, it goes straight out to the recipient, doesn't it?**

No, a drafted reply doesn't go out. With Claude for Outlook, the Claude add-in for your Outlook inbox and calendar, drafts stay unsent in the compose pane, which is the part of Outlook where you write a message. When Claude drafts an answer to an email, the text waits in that compose box while the Claude pane sits beside the message. The same holds for replies written in your own voice, which Claude can produce if you let it learn how you write.